A comment in a car-wash franchise's staff-training tool reads, "upload is transient, nothing is kept after the reply." The reviewer of the pull request doubts it, because the code saves an identifier for each equipment manual and uses it again the next week.

The reviewer is right. The tool uploads manuals through Claude's Files API, which follows a create-once, use-many-times approach: content goes into Anthropic's storage, and a `file_id` stands in for it in later Messages API requests. Uploads to `/v1/files` fall outside zero data retention (ZDR), because the Files API's ZDR status is "Not eligible". A stored file stays until it is explicitly deleted or reaches its configured expiration.

An accurate comment would say that manuals are retained under that rule and that the endpoint is not ZDR-eligible. A developer who later reuses the upload code in a project that needs ZDR then sees the limit immediately.